Five operations cover the life of a client matter in claude-for-legal's corporate-legal plugin: creating it, listing matters with status and an active flag, making one active, archiving one, and detaching from all of them to work at practice level only. They correspond to these commands, where `<slug>` is the matter's short name:

```
/corporate-legal:matter-workspace new <slug>
/corporate-legal:matter-workspace list
/corporate-legal:matter-workspace switch <slug>
/corporate-legal:matter-workspace close <slug>
/corporate-legal:matter-workspace none
```

Which operation runs depends on the first token of `$ARGUMENTS` passed to the `matter-workspace` skill.